Amara manages projects at a design studio. Claude should be able to read her Zoom documents and add new ones, and later she may want it to work with the studio's whiteboards too. Her question is which permissions each of those jobs takes.

For documents, the zoom-mcp runbook in the partner-built Zoom plugin, found in Anthropic's knowledge-work-plugins repository, names two minimum Zoom Docs MCP OAuth scopes. A scope is a permission attached to the access token.

- `docs:write:import` allows creating a new file by import.
- `docs:read:export` allows reading file content in Markdown format.

Amara checks that her Zoom Docs token carries both. Whiteboards are a different matter: the runbook says Zoom Whiteboard uses a separate scope set and points to `whiteboard/SKILL.md`, so that file is where she looks when she adds whiteboard work.